Property managers at a real estate firm rely on a tool that reads photos from apartment inspections, drafts condition reports, and keeps track of notes across a whole tenancy. The developer tuned its prompts for Claude Opus 4.7 over several months and dreads rewriting them all for a newer model.

Claude Opus 4.8 suits this product, and the rewrite can wait. Its particular strengths are long-horizon agentic work (tasks in which the model acts over many steps), knowledge work, vision, and memory tasks. Reading inspection photos draws on vision, and carrying notes forward draws on memory. Claude Opus 4.8 also performs well on existing Claude Opus 4.7 prompts without changes, so the developer can run the current prompts as they are. Any later tuning can target the behaviors that most often need it, such as response length, effort, and tool use.